**Q: Ways to keep state in sync across participants in a Zoom App? Ranked by difficulty, ideally.**

The Collaborative Apps guide in the Zoom plugin, part of Anthropic's knowledge-work-plugins repository, lists three synchronization patterns. SDK messaging is rated low complexity and relies on the Zoom SDK's `connect()` and `postMessage()`. Server relay is rated medium and passes state through your own backend over Socket.io or WebSocket. CRDT sync, the conflict-free approach built on Y.js and WebRTC, is rated high. The guide pairs each with a kind of app: simple counters and toggles for SDK messaging, polls, games and dashboards for server relay, and text editors and whiteboards for CRDT sync.